Claude Tag lets teams hand work to @Claude in any channel. Slack was its launch partner, according to Anthropic's Salesforce case study, originally published Oct 26 2026. The study lists Claude Tag among the ways Claude is used beyond engineering, next to Slackbot, the Claude-powered AI assistant that is built into Slack.